The same storage period applies to a record of an organization's standing on a security control whichever of three data-handling settings is in force. That record is a Security posture attestation in claude.ai, made up of fields (such as the control and its value) and a written comment. Anthropic holds both parts until someone clears the attestation or Anthropic deletes them with the organization. Using customer-managed encryption keys (CMEK), zero data retention (ZDR) for Claude Code or a HIPAA-ready Enterprise plan does not bring that point forward for the fields or for any comment already saved.